**Is there anything in the Zoom plugin for Claude about putting phone calling inside a CRM?**

Yes. The Zoom plugin, a partner-built plugin in Anthropic's knowledge-work-plugins GitHub repository, includes a use-case guide titled "Zoom Phone Smart Embed CRM Integration". It describes how to build CRM communication workflows by combining three pieces: Zoom Phone Smart Embed, Zoom Phone APIs authenticated with OAuth, and webhook/event ingestion.

The plugin as a whole is a Claude plugin for planning, building, and debugging Zoom integrations, and this guide is one of its general use cases. You can find it at `partner-built/zoom-plugin/skills/general/use-cases/zoom-phone-smart-embed-crm.md` in the anthropics/knowledge-work-plugins repository.